**I want to chart how each cost code's spend moves through the month. Must I send thirty one-day requests?**

One request with daily buckets does it. Set `time_bucket_width` to `1d`, and the Usage and Cost Analytics API returns separate rows for each day. In the Python SDK, with `cost_code` as the project tag key:

```python
client = anthropic.Anthropic()

rows = client.beta.organization.analytics.cost.list(
    starting_at="2026-11-01T00:00:00Z",
    ending_at="2026-12-01T00:00:00Z",
    group_by=["tags.claude_project[cost_code]"],
    time_bucket_width="1d",
    limit=1000,
)
```

Java and PHP call the parameter `timeBucketWidth`, while C# and Go call it `TimeBucketWidth`. It works the same way when you group by project, and the range can span up to 31 days. Project and project tag grouping is a beta feature for Claude Enterprise organizations with access to project tags.